The MCP Server Best Practices reference, a file in the mcp-builder skill of Anthropic's `anthropics/skills` GitHub repository, treats error handling as part of server security. Under its Security Best Practices heading it gives four rules for an MCP server: do not expose internal errors to clients, log security-relevant errors server-side, provide error messages that are helpful but not revealing, and clean up resources after errors.